If a skill you saved outside a plugin never loads in Claude Code, inspect its folder name. A character such as `<`, or an invisible one like a zero-width space, stops a skill folder from loading. The name may also collide with a reserved one: Claude Code won't load a non-plugin skill folder or command file called `anthropic-skills`, nor one whose name starts with the prefix `anthropic-skills:`.